# Migration guide: from rewriting requests to appending updates

Many Claude API applications regenerate the front of each request from current state. That habit conflicts with preserved thinking, a stable feature of Claude Fable 5.1 and 5.2, Mythos 5.1 and 5.2, Opus 5.5 and 5.6, Sonnet 5.5 and 5.6, and Haiku 5.5. A changed system prompt, tool list, or earlier message can invalidate the thinking after it, and the request then fails the prefix check, possibly with a 400 error. Each replacement below adds to the end of the conversation and stays there.

**Old: edit the system prompt when a mode changes.**
New: keep it the same, and on a model that accepts system messages, append one. Claude takes it as the operator's word.

```json
{
  "role": "system",
  "content": "Plan mode is off. You can edit files."
}
```

**Old: refresh the date or branch name in `system` or the first message.**
New: build those once. When a value changes, state it in a separate text block of the outgoing user message, after any tool results.

```json
{
  "role": "user",
  "content": [
    { "type": "text", "text": "Environment update: the current branch is now release-2." },
    { "type": "text", "text": "Run the tests again." }
  ]
}
```

**Old: push or pop entries in `tools`, including when an MCP server or plugin connects.**
New: append a system message carrying a `tool_addition` or `tool_removal` block, and send the beta header that fits the case.

**Old: empty `tools` to get a text-only reply.**
New: set `tool_choice: {"type": "none"}` on that request and resend `tools` untouched.